A wedding-venue booking site runs an agent on Claude Managed Agents that writes custom proposals for couples. The developer wants to show a "please reword your request" banner whenever a request is declined, but can't tell which part of the session's activity to hook into.

The place to look is the `session.status_idle` event. In Claude Managed Agents a refusal brings the turn to an end and the session goes idle, and this event is what reports it. The site's handler should therefore inspect each `session.status_idle` event it receives and show the banner when `stop_reason.type` or `stop_details.type` equals `refusal`. Both fields need checking, because one of them may be the only sign. If the agent uses async tools, later idle events can repeat the same refusal, so the banner logic should tolerate seeing it again.